# Briefing: Why Text Still Matters in an MCP App

**Subject.** An MCP app adds widgets, interactive components shown inline in chat, to an ordinary MCP server. Four recommendations in the `build-mcp-app` skill (Anthropic's `mcp-server-dev` plugin, `claude-plugins-official` repository) concern the text around the widget rather than its appearance.

**Before the call.** According to the skill, the tool description is the only thing Claude sees when deciding what to call. A tool with a widget must therefore say so in its description. The skill's sample wording is "Opens an interactive picker", which it credits with making Claude reach for the tool instead of guessing an ID.

**In the payload.** The description is also where a `note` field should be mentioned so that Claude populates it. The skill suggests a short `note` on each item that explains why Claude picked it, drawn as a callout on the item's card. Users then see the reasoning inline with the choice.

**In the result.** A read-only widget, such as a chart or preview that just displays data, shouldn't require a user action to complete. The tool should return a text summary together with the display widget, in the same result, which lets Claude keep reasoning without waiting.

**On hosts without widget support.** A tool points to its widget through metadata such as:

```typescript
_meta: { ui: { resourceUri: "ui://widgets/picker.html" } },
```

Hosts that don't support the apps surface ignore `_meta.ui` and render the text content as usual. When the handler already returns meaningful text or JSON (the widget's data), degradation is automatic, and Claude sees the data directly. The skill suggests confirming this with such a host or with MCP Inspector.